A Claude project that seems to be missing may simply be listed under a different tab. Projects that a user made personally appear under "Your projects," while those that other members opened up to the organization appear under "Organization." A third tab is labeled "Shared with you." Looking through each of these three tabs on the Projects page is the way to track the project down.